Lakshmi, a cloud engineer at a video startup, is asked to let Claude look things up in AWS when teammates ask in Slack. An access key with broad permissions already exists for the deployment scripts, and reusing it would take a minute.

For cloud APIs such as AWS and GCP, Claude Tag's recommended pattern is different: create a dedicated IAM principal with the narrowest policy that covers the work. That principal's credential goes into a connector, which gives Claude its own account in the tool. Lakshmi lists what her teammates will ask Claude to do, writes a policy permitting only that, and attaches it to a new principal made for the agent. The narrow policy matters because anyone in a channel where the connector applies can use the credential through Claude, and Claude can never exceed what the key allows.